**One of our Smart Reports suddenly has a different title. Is renaming tracked?**

Renaming has its own activity type in the Compliance API. When a Smart Report is renamed, `GET /v1/compliance/activities` returns a `claude_insights_report_renamed` activity. The rename can come from an organization admin or from the delegate who ran the report, where a delegate is a member the organization allowed to run reports on a limited scope. The renamed report is identified by `report_id`, a required string such as "insr_01HX...", and the event also carries an `actor` field. Passing `claude_insights_report_renamed` in the `activity_types[]` query parameter limits the results to rename events.